**Spellings and use of `organization_ids`**

`organization_ids` is written `organization_ids[]` in curl, `organizationIds` in Java, `organizationIDs` in PHP, `OrganizationIds` in C# and `OrganizationIDs` in Go. It resolves one `400` error in Usage and Cost Analytics API project reports (beta, header `analytics-usage-cost-2026-08-24`). The error occurs when a parent organization's key groups or filters by project and one of the organizations read has no access to project tags. List the other organizations in this parameter. The remaining rules for parent organizations continue to apply.